"AI Fluency for pK–12 educators" is a course on Claude Academy, listed in the Claude for K-12 collection. It helps pK-12 educators develop practical AI fluency, and it does so through an approach called the 4D Framework. The course is oriented toward supporting student learning while educators stay true to their mission and values.